Project tags for claude.ai projects have beta status on Claude Platform. The beta header that goes with the feature is:

```
ce-project-tags-2026-10-09
```

It applies to the project tag endpoints, which are called with an Admin API key and a project ID. Those endpoints handle both classic projects and projects in the new projects experience.